**From requirement to reviewed code: how T-Mobile's teams work with Claude**

Anthropic's December 17, 2026 article on T-Mobile shows Claude taking part in several stages of building software. The stages can be read as a sequence.

**Map the system first.** Before any code changes, teams ask Claude to build a knowledge graph, meaning a map of how a system works and what it connects to. Engineers use it to identify dependencies and to understand the behavior of neighboring applications. Most of this work is done in Claude Code, directly in the terminal where the engineers already work.

**Review requirements and shape the experience.** For T-Mix, T-Mobile's personalized wireless plan offering, Claude helped product and design teams at this stage.

**Turn requirements into code and tests.** NexCode is T-Mobile's in-house AI development platform. In it, Claude helps convert product requirements and designs into code that follows T-Mobile's standards, along with unit tests that check whether each piece works as intended.

**Review while writing.** Claude examines new code in NexCode as it is written, with the aim of catching problems before customers see them.

Two outcomes illustrate the pace. On T-Mix, Claude also helped engineers write, change, test, and refine the code, and this help, combined with T-Mobile's modernized technology and engineering expertise, made the launch possible in months. With NexCode, the article says, screen and analytics development sped up by 3x, so a job that once needed about three days came to need about one.